**Q: Does Anthropic's Small Business plugin give Claude any guidance on where ad numbers should come from, or does it just read whatever I hand it?**

It has written guidance. The Small Business plugin, published in the anthropics/knowledge-work-plugins GitHub repository, includes a skill called ad-manager, and that skill has a reference file at `small-business/skills/ad-manager/reference/data_sources.md`. The file covers three things. It lists where ad performance numbers come from, including which connectors exist. It explains how to get the numbers without a connector, mainly through CSV exports. And it describes how to reconcile the figures an ad platform reports with the figures in a CRM (customer relationship management system), since the two tell different stories about what the ads produced.